Finance is a plugin in the Claude plugin marketplace, listed at claude.com/marketplace/plugins/finance under the Finance category. Its listing describes it as streamlining finance and accounting workflows, from journal entries and reconciliation to financial statements and variance analysis, with the aim of speeding up audit prep and month-end close. The plugin's developer tier is Verified. In the marketplace, that label marks plugins that come from developers whose identity Anthropic has verified.